Some Claude applications move their data along a single line of steps. An input enters the first processing task, continues to the second, then reaches the third, and only after the last task does the application have its output. The steps happen one after another, in order. An application that arranges its Claude requests and other processing in this ordered sequence is using a chaining workflow.